`client.beta.organization.rbac_groups.retrieve` is the Python SDK method that reads one Claude Enterprise (claude.ai) group. It takes the group's `rbac_group_`-prefixed ID and corresponds to the Admin API request `GET /v1/organizations/rbac_groups/{rbac_group_id}`. The Enterprise Admin API key needs the `read:rbac_groups` scope, although a key with the read-only `read:org_audit` scope can make this call too. The returned object exposes fields such as `id`, `name` and `source_type`. Group endpoints are not available to Claude Console organizations.

```python
import anthropic

client = anthropic.Anthropic()

group = client.beta.organization.rbac_groups.retrieve(
    "rbac_group_01UvWxYzAbCdEfGhIjKlMn"
)

print(group.id, group.name, group.source_type)
```